A reminder that is direct and names a deadline, without warmth and without accusation, has the Firm tone and is reserved for customers scored `repeat-late`. Professional, judgment-free, factual follow-ups have the Neutral tone and go to those scored `occasionally-late`. Friendly messages that open with grace and treat the missed payment as an oversight have the Gentle tone, used for a `good-payer`. This mapping from payment-history score to tone governs the overdue-invoice emails of invoice-chase, a skill in Anthropic's Small Business plugin.